**Exact ID shape for Claude Haiku 4.5 on Bedrock's `bedrock-runtime`?**

The base ID is `anthropic.claude-haiku-4-5-20251001-v1:0`. Dated IDs, which Claude models before the 4.6 generation use, take this form on Amazon Bedrock (`bedrock-runtime`):

```text
anthropic.claude-{name}-{major}-{minor}-{YYYYMMDD}-v1:0
```

Compared with the Claude API's `claude-haiku-4-5-20251001`, there are two additions: `anthropic.` at the start and `-v1:0` after the snapshot date. To actually call the model, add an inference profile prefix such as `global.` or `us.` to the front of that base ID. This shape applies to `bedrock-runtime` specifically, since Amazon Bedrock (`bedrock-mantle`) lists these earlier models by an ID that has no date.